Lena, a doctoral student in microbiology, has a puzzling result: her bacteria grew faster under stress. She has bench time for two more experiments and has been keeping a notebook of guesses, unsure which deserve testing.

Claude Science, in beta on Pro, Max, Ultra, Team and Enterprise plans, adds research tools to Claude and helps with deciding what to test next. With it turned on, Lena talks through her results with Claude. Claude checks papers and scientific databases, proposes hypotheses for her to refine, and designs the experiments with her. She sharpens or discards the hypotheses, and the experimental plan comes out of the joint work.

When the thesis chapter becomes a paper, Claude can also review the literature and draft her manuscript. On her Pro plan she starts at claude.ai/science by selecting **Turn on Claude Science**.